**Q: A teammate says `path_prefix` and `depth` only work properly with the newer memory header when listing a Claude Managed Agents memory store. True?**

No. The endpoint that lists the memories in a memory store (beta) acts identically under `agent-memory-2026-07-22` and under `managed-agents-2026-04-01`:

```
GET /v1/memory_stores/{memory_store_id}/memories
```

With either beta header, `path_prefix` and `depth` apply the same way, and results are returned in a stable order that the server defines.

Send only one of the two headers. Combining them on a memory store request returns a `400` error. On Amazon Bedrock the one to send is `managed-agents-2026-04-01`, and `agent-memory-2026-07-22` should be left off.